One token separates two pairs of models in the overhead that the Claude API adds automatically for tool use. With at least one tool provided and `tool_choice` set to `auto` or `none`, a tool use system prompt of 286 tokens belongs to Claude Opus 5.5 and Claude Sonnet 5.5. The 285-token version belongs to Claude Opus 5.6 and Claude Sonnet 5.6.